Server tools running a second time is a possible side effect of retrying a failed structured-output request to Claude Opus 5.6 or Claude Sonnet 5.6. The retry may well produce JSON that fits the schema, and on a message thread it is sent as a new thread. Should it fail again, look for disagreement between prompt and schema, such as a prompt offering "urgent" as a priority while the schema's `enum` lists only "low" and "high". This procedure applies to Claude API responses that end in `stop_reason: "schema_enforcement_failed"`.